**Sign-in not completed (Claude for Government sign-in page)**

The **Sign-in not completed** page in Claude for Government has two meanings: the sign-in was canceled, or the exchange with the agency's identity provider failed. The identity provider is the system that members sign in through, such as Microsoft Entra, Okta, or ADFS. A tenant administrator should run **Test sign-in**, which names the likely cause.